Remote Control in Claude Code changed how it connected through a proxy in version 2.1.326 (November 16, 2026). Its requests began to use a CONNECT tunnel. The change came with a consequence for anyone behind a restrictive proxy: if the proxy refused CONNECT, Remote Control stopped and reported an error.